To retire the secret that signs deliveries for an organization webhook endpoint and get a fresh one, send a POST to `/v1/organizations/webhooks/{webhook_endpoint_id}/regenerate_signing_secret` in the Claude API. The old secret stops working immediately. This operation is named Regenerate Organization Webhook Endpoint Signing Secret. It belongs to the organization webhook endpoints beta, which requires `anthropic-beta: webhooks-2026-10-07` on every request, is enabled by Anthropic per organization, and is unavailable where HIPAA readiness is enabled.